`iter.Err()` reports any failure that occurred while listing the versions of a Claude Managed Agents (beta) agent in the Anthropic Go SDK. It is needed because `client.Beta.Agents.Versions.ListAutoPaging` returns a single value, the iterator, with no error beside it. The check belongs after the `iter.Next()` loop has finished.

```go
iter := client.Beta.Agents.Versions.ListAutoPaging(ctx, agent.ID, anthropic.BetaAgentVersionListParams{})
for iter.Next() {
    fmt.Println(iter.Current().Version)
}
if err := iter.Err(); err != nil {
    panic(err)
}
```